An independent biotech consultant on a Max plan wants Claude to search PubMed and ClinicalTrials.gov directly, and she would prefer not to set up each service separately.

Adding **Claude Science: Life sciences** handles this. Some of its plugins list connectors, which let Claude use an outside service: PubMed, bioRxiv, Clinical Trials (for ClinicalTrials.gov), and ChEMBL. On a Pro, Max, or Ultra plan, Claude connects them when she adds the set, provided two settings are on: **Create and edit files** and **Use the internet while making files**. She should check both before adding it. One of her clients uses an Enterprise plan, where the route differs. On Team and Enterprise plans, Claude can connect these connectors for members when an Owner turns on **Claude Science: Life sciences**.